**Why members cannot see a freshly uploaded plugin**

A plugin just created through the Claude Enterprise Plugins API may be invisible to members even though the upload succeeded. New plugins made this way begin without any access settings, organization-wide or per group, and take whatever default their containing marketplace provides. If a default was configured, that value applies. If none was, the plugin stays hidden. Giving it an installation setting such as `available` changes this, and the hidden state it otherwise starts in is named `not_available`.